**A tool printed an API key into a session. Where does it go when risk detection runs?**

*Self-hosted Claude Managed Agents. The key showed up in a tool result, and I assumed the review would leave that part out.*

The key goes to your inference provider along with the rest of the session. A risk detection check sends the content of each session that it reviews, and that includes any credential that appears in a tool result.

Self-hosting the server doesn't keep the review local: reviews are calls to Claude Haiku 5.5 made through your inference provider, so the session history is sent there. A related control is credential vaults, which keep credentials out of the agent's prompt and sandbox and can be used together with risk detection.